Tomás keeps two terminals open. One runs a Claude Code session, and in the other he has just used a `claude plugin` shell command to turn on a formatting plugin. Back in the session, nothing has changed. He is puzzled, because yesterday he enabled a plugin through the `/plugin` panel and it took effect as soon as he closed the panel.

The difference is where the change was made. When you close the `/plugin` panel with pending changes that you made inside it, Claude Code runs `/reload-plugins` on your behalf. Changes made outside the panel, such as a `claude plugin` command in another terminal, get no automatic reload. Tomás has to type the command into the session himself:

```text
/reload-plugins
```

That applies the pending change to the running Claude Code session without restarting it.